A support engineer compares tickets from three colleagues who share one broken plugin catalog. Each pasted different Claude Code text, and she assumes three separate faults.

Version differences can account for it. Current Claude Code reports a marketplace (a catalog it installs plugins from) whose entry failed a check as `is added but ignored`, with the reason and fix.

Before v2.1.286, whatever the reason, `claude plugin list` reported such a marketplace as `Marketplace <name> not found`, and the `/plugin` **Errors** tab reported it as `Marketplace "<name>" is registered but was refused (see the debug log)`. The reason appeared only in the debug log. In v2.1.286 itself, the reason and fix sentences used different wording, such as `Its recorded location is network-shaped or unclassifiable (never probed)`.

She asks each colleague for their Claude Code version, and asks those on versions before v2.1.286 for the debug log.